**Q: MCP only works over stdin/stdout, right?**

No. Standard input/output is how the MCP client and MCP server communicate in the most common Model Context Protocol (MCP) setup, where both run on one machine, but it isn't the only choice. They can also connect over:

- HTTP
- WebSockets
- Various other network protocols

MCP is transport agnostic, which means the client (the bridge between your application server and MCP servers) and the server (the provider of tools) can use different communication methods. For instance, the MCP client inside your server can exchange messages in both directions with an MCP server for GitHub over WebSockets instead of standard input/output.